A financial firm may want ready-made tools that its teams use directly, or it may want to build and run applications and agents of its own. For direct use, Anthropic names Claude Chat, Claude Cowork, Claude Code and the add-ins for Microsoft 365. For building and running custom applications and agents, it names the Claude Platform. This two-form split comes from Anthropic's guide "Claude for the financial industry."